Observational verification is checking Claude's work by looking at it: reviewing the diff, running the test or skimming the output after Claude edits a file or produces a report. Anthropic's AI fluency research treats it as real verification with a limit. Observation catches only the errors you can see. It misses wrong assumptions, missing context and plausible-but-false claims. A diff that compiles can still encode the wrong approach, and a report that reads cleanly can still cite the wrong source.